A coding-bootcamp platform grades 8,000 submissions a week against one lengthy rubric. Feedback goes out on Monday, so the team already sends the work in bulk. They still pay to include that rubric in every request and wonder whether anything more can be saved.

Prompt caching works inside the Message Batches API. Batches process Messages requests asynchronously and cut costs by 50 percent. Prompt caching lets requests reuse shared content that is marked with `cache_control`. The pricing discounts of the two features can stack, so using both can save more. The rubric goes in a block like this in every request:

```python
{"type": "text", "text": "<grading rubric>", "cache_control": {"type": "ephemeral"}}
```

The extra saving depends on cache hits, and in batches those are best-effort only, because requests run asynchronously and concurrently. The team should not assume that every submission will reuse the cached rubric.